Halfway through building a training schedule, a running-coach agent needs to know whether the athlete is aiming for a 10K, a half marathon or a full one. Today the question appears as ordinary chat text, users scroll past it, and the agent on the Claude API carries on with a guess. The developer wants tappable choices and a real pause.

Actions that benefit from custom UI are good candidates for dedicated tools, which are tools defined for one action with typed arguments. Claude Code is the example to follow: it promotes question-asking to a tool so that the question can render as a modal, present options and block the agent loop until it is answered. The developer defines a question tool that takes the question and its options. The harness, the app code that handles Claude's tool calls, shows them in a dialog and returns the athlete's choice.